Before the claude-cookbooks research agent from Anthropic can be deployed to Modal, the Anthropic API key has to be saved on Modal's side. It goes into a Modal secret called `anthropic`, created with this command:

```bash
modal secret create anthropic ANTHROPIC_API_KEY="$ANTHROPIC_API_KEY"
```

Two steps come ahead of it: `pip install modal` to get the package, and `modal setup`, which handles authentication through a browser window. These three commands are the prerequisites for Tier 2, the cookbook's Modal deployment.